`deploy-preview.yml` and `deploy-infrastructure.yml` are two deployment workflows in the archived anthropics/riv2025-long-horizon-coding-agent-demo repository. The first deploys the frontend to S3 + CloudFront, and the second runs `cdk deploy` for backend resources. According to the repository's `BUILD_PLAN_TEMPLATE.md`, `deploy-preview.yml` expects the frontend build to produce a `dist/` folder. A project whose build output differs has to update the find pattern in that workflow.